# Reading events compared under Claude Code's sec-default mod

Claude Code's sec-default mod protects an organization's configuration from the user tier, which holds the plugins a person installs. Unless a required organization mod has stopped running, it has just three moves: skip the user tier (`next.to(e, "append")`), refuse a user-tier caller or module by name (a `deny` when `next.origin.tier` is `user`, `{ refuse }` when a module's pinned `e.tier` is `user`), or pass (`next(e)`). The events below mostly get the first move, and they differ in what a person's plugin keeps.

| Event | What a person's hook loses | What remains |
| --- | --- | --- |
| `settings.*` | It cannot rewrite what any caller reads as settings, sec-default's own policy reads included. | A non-read settings event that a plugin raises passes only when a person caused it. |
| `session.info`, `session.redact` | It cannot rewrite session information, `dataRules` included, see text handed in for masking, or change what comes back. | The plugin still makes both calls. |
| `state.get` under `engine` | It cannot rewrite the mode, the rules or other engine values. | The plugin still reads them, and a plugin's own values pass. |
| `telemetry.log` with `to` set to `collector` | It does not run on that stream, whoever set the collector up and whichever plugin logged the record. | The record reaches the exporter as the organization's tiers and the built-ins leave it. |
| `session.identity` | It neither sees nor answers the event. | A `user`-tier call resolves with `deny`, and other callers skip the user tier. |

An organization's plugin left in the `user` tier also loses its hook on the collector stream.

Where sec-default is not seated, by design, a person's `session.identity` hook sits above `privacy` and can see or answer a call no organization's mod made. It sees `accountId`, `accountCreatedAt` and, under a pin, the organization's fields and the pinned `email`.